**Progress updates: which block type carries them (Claude API)**

Progress updates, the notes an agent writes between tool calls, are returned as thinking blocks on the Claude models that write them. Those blocks are empty by default. An interface that hasn't been set up to show the updates therefore has nothing to present between one tool call and the next, and the agent looks idle. Not every model writes these notes. On those that do, showing progress updates resolves the apparent silence.